**Conveying style and level of detail to Claude**

Style and level of detail are the two things that, by Anthropic's skill-writing guidance, come across to Claude more clearly through examples than through descriptions on their own. This is the stated rationale for adding input/output pairs to a skill whose output quality depends on seeing examples. The claim appears under the Examples Pattern in `output-patterns.md`, a reference file of the skill-creator skill in the financial-analysis plugin of the anthropics/financial-services GitHub repository.